The default mode of the `update` skill, part of the productivity plugin in anthropics/knowledge-work-plugins, proceeds in seven steps. Claude (1) loads the current state, (2) syncs tasks from external sources, (3) triages stale items, (4) decodes tasks to find memory gaps, (5) fills those gaps, (6) captures enrichment, meaning richer context found in the tasks, and (7) reports a summary of what changed in tasks and in memory.